**Question:** Long web pages are eating my context. Can I put a hard token ceiling on everything web fetch brings back, PDFs included?

**Answer:** You can limit page text, but the ceiling is neither exact nor universal. The web fetch tool `web_fetch_20250910` in the Claude API beta Messages endpoint accepts an optional `max_content_tokens` number, with a minimum of 1. It sets the maximum number of tokens used by including web page text content in the context.

```json
{
  "type": "web_fetch_20250910",
  "name": "web_fetch",
  "max_content_tokens": 20000
}
```

Two caveats apply. The limit is approximate, so don't treat 20,000 here as a precise count. It also does not apply to binary content such as PDFs, which means a fetched PDF is not held to this number.